A yes-or-no answer suits one message, and Anthropic's Python function `moderate_message_with_definitions` requests exactly that from Claude through a Boolean field:

```
"violation": <Boolean field denoting whether the message should be moderated>,
```

With many messages in the same Claude API prompt, the requested output changes. The batch moderation example asks for a JSON object that lists the messages containing violations, each with an `id`, `categories` and an `explanation`. Code adapted from the single-message version therefore has to loop over a list instead of testing one flag, and it finds that list under the key `"violations"`.